**Reporting a custom tool's outcome to a Bedrock session**

After running a custom tool for a beta Managed Agents session on Amazon Bedrock, the application identifies the call by the id of its `agent.custom_tool_use` event. Waiting for a `session.status_idle` event to list that id in `stop_reason.event_ids` is unreliable, as it may arrive much later or not at all. The id goes into `custom_tool_use_id` (1 to 128 characters), optionally with the tool's `content` and an `is_error` flag for a failed execution. Send Events accepts these fields as a `user.custom_tool_result` event.

```json
{
  "type": "user.custom_tool_result",
  "custom_tool_use_id": "<id of the agent.custom_tool_use event>",
  "content": [
    {"type": "document", "source": {"type": "url", "url": "https://example.com/report.pdf"}}
  ],
  "is_error": false
}
```